**The Open external link modal in Claude**

**Open external link** is the confirmation modal that Claude displays by default when an MCP App, an app that a connector embeds in Claude, sends a `ui/open-link` request for a web URL. The modal shows the destination URL and appears before any navigation happens. Its job is to protect users from being silently redirected by the embedded app. Connectors published in the Connectors Directory can declare trusted destinations that skip it.